`MessageContentParam` is a union type in the Claude Messages API, meaning that a value of this type may take one of several forms. It has two forms: a plain string, or an array whose items are `ContentBlockParam` objects. Anthropic's API reference writes the definition on a single line.

```
MessageContentParam = string or array of ContentBlockParam
```